Two ski resorts have merged, and their trail-conditions assistants came with them. One reaches Claude through Microsoft Foundry, another through Google Cloud, and a lift-ticket bot runs on Amazon Bedrock. The engineering lead wants all three on the same footing and has to check where that is possible.

The setting in question is the Claude API version, and the newest is `2026-10-21`. That version was released on the Claude API, Claude Platform on AWS, Microsoft Foundry, Claude Models on Google Cloud (Anthropic managed) and Claude Models on Google Cloud (Google managed). The Foundry and Google Cloud assistants can both move to it.

Amazon Bedrock depends on the model. Version `2026-10-21` became available there for Claude 4.7 and later models. If the lift-ticket bot uses an earlier Claude model on Bedrock, it keeps the API version it uses today.